**Does `safeguards_storage: internal` only change where data is stored?**

*My understanding was that flipping `safeguards_storage` to `internal` is purely a location change and the workspace otherwise carries on as before. Correct?*

It does more than that. Setting the Admin API field `safeguards_storage` to type `internal` detaches your customer-owned bucket, and the workspace also leaves Enterprise Frontier Safeguards (EFS, in beta).

After the change takes effect, new Sealed Safety Data from that workspace is written to Anthropic-managed storage. The exception is a workspace that returns to Legacy Zero Data Retention (ZDR). To see whether your bucket has stopped receiving data, send test requests with no sensitive data and list the bucket until no new objects appear. If `transcripts_storage` names the same bucket, set it to `internal` too.